**Q: I figured Anthropic's reply to a check from our self-hosted Agent Proxy is a bare yes or no. Can anything sensitive come back in it?**

It can. In a Claude Code self-hosted Agent Proxy setup, the proxy sends Anthropic a check, a description of a request, before it forwards that request, and Anthropic answers each check. The answer can carry secrets and tokens from the credentials saved in your organization's settings.

Anthropic stores the credentials that you save in those settings, so these values travel from Anthropic to the proxy in your network. They are separate from any secrets you keep on the proxy's own machine, which the proxy holds itself.